**Q: Writing an adapter for the full hill-climb viewer. What must it produce?**

It has three jobs. An adapter lets the claude-api skill's full report viewer (`build-report.mjs`) display a run directory that doesn't match the standard `/claude-api hillclimb` layout, and it does so as follows:

1. It assembles `Turn[]`, the transcript turns, from your raw content blocks.
2. It computes `RepResult.perf`, the performance data, from `usage`.
3. It declares the metrics that your eval uses.

All of this usually fits in a few dozen lines, written to the schema in `shared/evals/report/SCHEMA.md` and handed straight to `render()`. Adapters work with the full viewer only, not with the lite builder.